**Q: I came across something called "What If the Refiner Built This." What is it, and who made it?**

What If the Refiner Built This is a plugin listed on the Claude marketplace, at claude.com/marketplace/plugins/what-if-the-refiner-built-this. The listing credits it to Lex from SigmaStudioz. It includes a single skill, which carries the same name in hyphenated form: `what-if-the-refiner-built-this`. As the listing describes it, the plugin's purpose is to take something that already works and make it quicker, clearer and harder to get wrong for the person who uses it. The page has an "Add to Claude" link for adding the plugin.